Gyms make up most of the customer list for a workout-planning app built on Claude through Amazon Bedrock. A physical therapy clinic now wants to join, and its prompts would contain patient records that count as protected health information (PHI). The app's developer assumes that the Business Associate Agreement (BAA) his company signed with its cloud provider lets him give the clinic the same customer-controlled storage of retained prompts and responses that he plans for the gyms.

That storage comes from Enterprise Frontier Safeguards (EFS), and EFS must not be used for traffic that includes PHI. A BAA with the cloud provider makes no difference, so the clinic's traffic stays out of EFS. He should also check whether his company has a BAA with Anthropic: if it does, EFS is not currently available for his organization on Amazon Bedrock.